# Helm and Docker Compose side by side: rerunning MCP tunnel setup after a wrong value

A Claude Enterprise MCP tunnel's setup component saves the tunnel domain and ID on its first run. When setup also issued the server certificate, a corrected value takes effect only after you delete the saved domain and run setup again, and this holds when the ID alone was wrong. Installs with their own server certificate, which includes every install made with `kubectl apply`, never run setup and follow a different procedure. A research preview tunnel needs release 3.0.0 or later.

| | Helm | Docker Compose |
|---|---|---|
| Saved domain | `tunnel-domain` key in the `mcp-tunnel` Secret | `data/tunnel-domain` on the first host |
| When to run setup | Immediately | Immediately |

**Helm.** Have the upgrade ready before you patch the Secret, since new pods can't start until setup passes. Fill in the chart version and digest that you recorded, and replace `mcp-tunnel` if your install has another name.

```bash
kubectl -n mcp-tunnel patch secret mcp-tunnel -p '{"data":{"tunnel-domain":null}}'

helm upgrade mcp-tunnel \
  oci://us-docker.pkg.dev/anthropic-public-registry/charts/tunnel:<chart-version>@<chart-digest> \
  -n mcp-tunnel \
  -f values.yaml --set setup.force=true &&
  kubectl -n mcp-tunnel rollout status deployment/mcp-tunnel &&
  kubectl -n mcp-tunnel get pods -l app.kubernetes.io/component=gateway
```

Argo CD replaces the upgrade with a full sync and leaves `setup.force` out.

**Docker Compose.** Work in the first host's deployment directory. If you hold no setup token for the correct tunnel, two commands are enough:

```bash
sudo rm data/tunnel-domain
docker compose run --rm -T setup
```

If an Owner gave you a setup token for the correct tunnel, swap the second command for this one and paste the token when prompted:

```bash
(
  printf 'Setup token: '; read -rs API_TOKEN; echo
  export API_TOKEN
  docker compose run --rm -T -e API_TOKEN setup </dev/null
)
```

Neither platform is finished at this point. Helm still needs a pod restart after the rollout, and Compose still needs the change applied and added hosts corrected.